**Session-level `anthropic.sessions.<method>` span names**

Six OpenTelemetry span names from the Claude API and the Anthropic SDK cover the session-level endpoints of the Sessions API. Each name corresponds to one HTTP method and path.

| Span | Endpoint |
| --- | --- |
| `anthropic.sessions.create` | `POST /v1/sessions` |
| `anthropic.sessions.list` | `GET /v1/sessions` |
| `anthropic.sessions.retrieve` | `GET /v1/sessions/{session_id}` |
| `anthropic.sessions.update` | `POST /v1/sessions/{session_id}` |
| `anthropic.sessions.delete` | `DELETE /v1/sessions/{session_id}` |
| `anthropic.sessions.archive` | `POST /v1/sessions/{session_id}/archive` |